**U+FEFF and U+180E in a command**

U+FEFF (byte order mark) and U+180E (Mongolian vowel separator) are invisible characters, and Claude Code does not run a command that contains either one. It reports the refusal with this message:

```
command contains the invisible character U+FEFF (byte order mark) or U+180E (Mongolian vowel separator), and was not run
```

The behavior is shared by the CLI, the Desktop app and cloud sessions.